**Team communication before an SSO migration (Claude and Claude Console)**

Clear communication with the team is one of the recommended steps before implementing single sign-on (SSO) for a Claude or Claude Console organization. It begins with two actions. The organization notifies all employees about the upcoming migration to SSO, and it provides a clear timeline for when the change will occur. The notice is meant for every employee, which includes people who will not be added to the SSO application.